The job-post-builder skill in Anthropic's small-business plugin has an explicit instruction about pay: "Don't invent a range." Its gotchas file spells out what Claude should do when compensation isn't provided. The range is omitted from the job post entirely, and the offer letter carries a bracketed placeholder:

```
[ANNUAL SALARY — confirm with HR]
```

The file explains that inventing compensation figures creates legal and HR liability.